While debugging an agent for a newsroom's data desk, Amara wants to see two things side by side: the settings recorded for individual tools and the defaults for the agent's tools overall. Both are readable through the `anthropic_beta_agents` data source in the Anthropic Terraform provider, a public beta release.

Each agent in `items` has a `tools` list, and one nested attribute of a tools entry is `agent_toolset_20260401`. It holds two read-only attributes. The first, `configs`, is an Attributes List whose entries are organized by tool name, such as `bash` or `read`. The second, `default_config`, has the type Attributes and contains the resolved default configuration for agent tools.

```text
items.tools.agent_toolset_20260401.configs          Attributes List
items.tools.agent_toolset_20260401.default_config   Attributes
```

Amara loops over `configs`, since it is a list, and reads `default_config` directly.